Nadia maintains a training company's Zoom app. She has finished configuring the Zoom Apps SDK and now has to switch the meeting to her custom view and find out who is present, so that she can place each person.

The Immersive Experiences guide in the Zoom plugin for Claude, kept in Anthropic's `knowledge-work-plugins` repository, gives two calls that follow `zoomSdk.config()`:

```javascript
// Start immersive mode
await zoomSdk.runRenderingContext({ view: 'immersive' });

// Get participants and layout them
const { participants } = await zoomSdk.getMeetingParticipants();
// ... position participants with drawParticipant()
```

The first call starts immersive mode, in which the app's Layers API layout replaces the standard gallery view. The second returns the attendees as `participants`, and Nadia then positions them with `drawParticipant()`. The guide's quick start lists all three method names among the capabilities passed to `zoomSdk.config()`.